**Reading a deployment call argument by argument (Python SDK)**

One call in the Python SDK puts a Claude Managed Agents agent on a schedule. The feature is in beta, and the method sits under `client.beta`. Here `client` is the SDK client, while `agent` and `environment` were created earlier.

```python
deployment = client.beta.deployments.create(
    name="Weekly compliance scan",
    agent=agent.id,
    environment_id=environment.id,
    initial_events=[
        {
            "type": "user.message",
            "content": [{"type": "text", "text": "Run the weekly compliance scan."}],
        },
    ],
    schedule={
        "type": "cron",
        "expression": "0 20 * * 5",
        "timezone": "America/New_York",
    },
)
```

The arguments fall into two groups: the session configuration that each run needs in order to execute, and the timing.

`agent` and `environment_id` supply the agent configuration and the environment configuration. Both are mandatory. This call leaves out the optional extras, which are files, GitHub, memory stores, and vaults. Adding a `file` or `github_repository` resource would be possible only if `environment` is a cloud environment.

`initial_events` carries the instruction that begins each session. The list may not be empty. This one holds a `user.message`, and the other accepted event type is `user.define_outcome`.

`schedule` is what distinguishes the call from plain session setup. Its `expression` is cron syntax and its `timezone` fixes the clock that the expression refers to, so this deployment is due on Fridays at 8:00 PM New York time. Expressions resolve to the minute and no finer. Developers porting the call to C# or Go write `Schedule`, `Expression`, and `Timezone` with capital letters.